**Approve in Microsoft Entra** is a link on the configuration form of the local Microsoft 365 connector for Claude Desktop. It shows up once the **Access** field, which holds the connector's scope list, differs from the default scopes. A Microsoft Entra administrator who uses the link can consent to everything under **Access** at once, and **Copy link** copies it so that it can be sent to that person. The admin console displays the link, as does the in-app configuration window in Claude Desktop 20.10192.0 or later.